Access Transparency runs on two clocks that are worth keeping apart. After the feature turns on in Claude Platform, it starts recording views of your data by Anthropic personnel within 2 hours. Once recording is under way, an individual `anthropic_access` event can reach your Compliance API Activity Feed as late as 2 business days after the access that it describes.